`sshClientPath` names the SSH client program for Claude Desktop SSH remote sessions. On Windows, with `sshTransport` unset or `auto`, the app connects with its built-in SSH client if that path names a client other than Microsoft OpenSSH 9.4 or later and doesn't begin with `%LOCALAPPDATA%\`. The named program is still run for two jobs: reading the user's SSH configuration and running the session's terminal.